**Forum thread: "Added `strict: true` and now my Claude API request is rejected"**

**Question.** My shipping tool on the Claude API was receiving a `priority` argument that my schema doesn't have, and `weight` often had the wrong type. I set `strict: true` on the tool and now get `Invalid regex in pattern field: ...`. My tracking-code `pattern` is:

```
^(?!TEST)[A-Z0-9]+$
```

Was strict mode a mistake?

**Accepted answer.** Strict mode fits your symptoms. A parameter missing from the schema is likely model over-generation without strict mode, and wrong types likely come from an ambiguous schema. `strict: true` is the fix for both. Its absence is also one likely cause of values outside an enum. The condition is that your schema must fall within the subset that strict mode supports.

Your `(?!TEST)` is a lookahead. In a strict tool's `pattern`, lookaheads, lookbehinds and syntax errors all produce the "Invalid regex" message. Take the lookahead out and check the remaining syntax.

There is a second, separate error that you could meet while rewriting: `Unsupported regex feature in pattern field: ...`. It is raised for features that strict mode can't compile, such as a backreference, a word boundary or a large `{n,m}` range, and the cure is to simplify the pattern.

**Follow-up.** What if my schema can't be made to fit the subset?

**Reply.** For the wrong types, add `input_examples` to the tool definition as the alternative fix. Examples also help when Claude picks values outside an enum, where they show valid choices, and when a tool with an overly generic schema is never called. For invented parameters, the fix to aim for remains `strict: true` on a supported schema.